**`extra_headers` and `default_headers`: two things to scan for**

`extra_headers` and `default_headers` usually need no edit in an upgrade to the `anthropic` Python SDK 1.x, but two patterns do. A `bytes` value now raises and must be `.decode()`d. A header name written in two casings no longer produces two lines, because a later entry replaces an earlier one of the same name whatever its casing. Where the code relied on both being sent, it sends one comma-joined value, a change the project owner decides on.

```python
extra_headers={"x-sig": sig_bytes.decode()}
default_headers={"x-route": "east,batch"}
```